**How does an MCP server know that an HTTP request was cancelled?**

When a client of a Model Context Protocol (MCP) server abandons a request over HTTP, the server learns it from the transport itself. Each request is answered on a response stream of its own, so a disconnect can refer to only one request. SEP-2575 ("Make MCP Stateless", Final, created 2025-06-18) builds on this and requires the server to read the closing of the SSE (`text/event-stream`) response stream as cancellation. Protocol changes made after the proposal was finalized appear in the current specification and its changelog, not in the SEP.